**Task know-how that Claude loads on demand**

Some jobs, such as producing a spreadsheet, come with their own instructions and supporting files. Claude Platform has a way to bundle such material by task so that Claude loads it when it becomes relevant. These bundles are called Agent Skills. Anthropic offers pre-built ones, among them `xlsx`, `docx`, `pdf` and `pptx`, and on the Messages API they run through code execution inside a container.